**I'm new to MCP and keep seeing a `_meta` object in messages. What is it, and can I put my own things in there?**

In the Model Context Protocol (MCP), `_meta` is a property or parameter that lets clients and servers attach additional metadata to their interactions. In a `tools/call` request, for instance, it sits inside `params`, next to `name` and `arguments`.

You can add your own keys if they follow the key name format, for example with a reverse DNS prefix such as `com.example/`. The 2026-07-28 specification reserves certain key names for protocol-level metadata, though, and implementations MUST NOT make assumptions about the values at those keys. Reserved keys include `progressToken` and `io.modelcontextprotocol/protocolVersion`, and any prefix whose second label is `modelcontextprotocol` or `mcp` is reserved for MCP use.